**Option 1 and Option 2 in the vision example**

Anthropic's Python vision example for the Claude Messages API labels its halves "Option 1: base64-encoded image" and "Option 2: URL-referenced image". Each half is a full, separate call to `messages.create` on `claude-opus-5-6`, with the same picture and the same question, "What is in the above image?" The `base64` request runs first and the `url` request runs second. The two options illustrate alternative source types, so an application should choose one and send a single request.